**The `/skills` command in Copilot Chat**

`/skills`, typed in the Copilot Chat panel of VS Code with GitHub Copilot, lists the Agent Skills that are available. After creating a skill such as `roll-dice` and selecting **Agent** mode, a user types it to confirm that the skill appears in the list. If the skill is absent, the thing to check is the location of its file, which should be this path relative to the project root:

```
.agents/skills/roll-dice/SKILL.md
```